Test requests are how a platform that holds the bucket verifies its Enterprise Frontier Safeguards (EFS) setup on Claude Platform. They are Claude API requests sent through the workspace with EFS on, carrying the customer's user profile ID in the `anthropic-user-profile-id` header. Anthropic attributes them to the customer whose ID they carry, which is why the platform uses harmless test content.